**Two customers compared: SK Telecom and Thomson Reuters on fine-tuning Claude**

On July 10, 2024, Anthropic announced a preview of fine-tuning for Claude 3 Haiku in Amazon Bedrock, which lets customers customize the model's knowledge and capabilities for specialized business tasks. The announcement featured two companies at different stages: one reported results from a fine-tuned model, and the other described what it expected.

| | SK Telecom | Thomson Reuters |
|---|---|---|
| Business | One of the largest telecommunications operators in South Korea | Global content and technology company serving professionals in legal, tax, accounting, compliance, government and media |
| Speaker | Eric Davis, Vice President, AI Tech Collaboration Group | Joel Hron, Head of AI and Labs |
| Stage | Had trained a custom Claude model for customer support workflows | Had seen positive results with Claude 3 Haiku and looked ahead to fine-tuning it |
| Figures | 73% increase in positive feedback for agents' responses; 37% improvement in key performance indicators for telecommunications-related tasks | None given |

Davis also described the work that SK Telecom's fine-tuned model performs. It generates topics, action items and summaries from customer call logs, and it breaks complex customer issues down into manageable steps for better problem-solving.

Hron's statement was an expectation. He anticipated that optimizing Claude 3 Haiku in Amazon Bedrock around Thomson Reuters' industry expertise and specific requirements would bring measurable improvements and high-quality results at even faster speeds. In his words, "We've already seen positive results with Claude 3 Haiku, and fine-tuning will enable us to tailor AI assistance more precisely."